Running pyvar's derivatives-pricing functions, 62 in total, on the live pyvar.com API is the stated job of a skill available through the Claude marketplace on claude.com. That skill is called `pyvar-derivatives`, and it comes as part of the Pyvar Derivatives plugin, whose marketplace page describes the skill's purpose in those terms.